**Local MCP servers setting in Claude Desktop on 3P**

**Settings > Developer** is where users of Claude Desktop on third-party (3P) add local MCP servers, unless an administrator has restricted this. If that page is missing, the user goes to **Settings > Desktop app**, clicks **Manage** next to **Extensions**, and scrolls to **Local MCP servers**. An administrator who sets `isLocalDevMcpEnabled` to `false` in the managed configuration stops users from adding local servers in Settings.